A biotech founder drafting a phase 2 protocol needs wording for two cases: a participant who stops the drug midway, and a worrying new exam result that appears after enrollment. The NIH/FDA clinical trial protocol template in Anthropic's anthropics/healthcare repository supplies example text in Section 7.1, offered as a guide to customize. It begins: "Discontinuation from <study intervention> does not mean discontinuation from the study, and remaining study procedures should be completed as indicated by the study protocol." The angle brackets mark where the founder inserts the product's name. For the second case, the example says that if a clinically significant finding is identified after enrollment, including but not limited to changes from baseline, the investigator or qualified designee will determine whether participant management needs to change. Any new clinically relevant finding will be reported as an adverse event (AE).